**Checking repeatedly whether a batch is done**

Tomás grades short essays for an online course using Claude in bulk. His workaround for knowing when a job finishes is to wait until lunch and hope. He wants a loop that checks regularly, but he worries that asking many times might disturb the job or start something twice.

The Claude API's Retrieve a Message Batch endpoint, `GET /v1/messages/batches/{message_batch_id}`, is idempotent: calling it again has the same effect as calling it once. It is meant to be usable for polling, which means asking repeatedly until a Message Batch has completed. Tomás can call it in a loop with his batch's ID and read the returned `MessageBatch` object each time. Once the batch is done, he fetches the output by making a request to the URL in the response's `results_url` field.